A parking-garage operator tags customer messages with Claude Haiku 4.5 from a shell script. Its developer guessed the Amazon Bedrock name by copying the short style of `anthropic.claude-haiku-5-5` and changing the digits.

Claude Haiku 4.5 is one of four models whose `bedrock-runtime` base ID includes a date and ends in `-v1:0`:

| Model | Base model ID |
| :-- | :-- |
| Claude Haiku 4.5 | `anthropic.claude-haiku-4-5-20251001-v1:0` |
| Claude Opus 4.5 (deprecated) | `anthropic.claude-opus-4-5-20251101-v1:0` |
| Claude Opus 4.1 (deprecated) | `anthropic.claude-opus-4-1-20250805-v1:0` |
| Claude Sonnet 4.5 (deprecated) | `anthropic.claude-sonnet-4-5-20250929-v1:0` |

Requests put a routing prefix in front, for example `global.anthropic.claude-haiku-4-5-20251001-v1:0`. These IDs contain a colon, so a script that signs requests with cURL needs version 8.9.0 or later, which signs that path correctly.